**Which members of my Java class end up in the JSON schema for Claude structured outputs?**

By default, the public ones. Structured outputs make Claude answer with JSON that follows a schema, and the Claude Java SDK can build that schema from a class you pass to `outputConfig(Class<T>)`. Every property exposed through a `public` field or a `public` getter method is included. Fields and getters that aren't `public` are left out.

```java
static class Book {
    public String title;      // included
    private String shelfNote; // excluded: non-public, no public getter
}
```

That rule is only the default. Jackson annotations override it in both directions: `@JsonIgnore` drops a `public` member, and `@JsonProperty` brings in a non-`public` one.